A sales team carrying client context from one deal to the next, a product team keeping specifications across sprints, and an executive following initiatives without rebuilding context each time are the uses Anthropic described in September 2025. Each depends on Claude learning professional context and work patterns, such as team processes, client needs, project details and priorities. The Claude app feature that does this learning is called memory.